**Q: Am I right that `sources.instructions`, `sources.model` and `sources.reply_mode` all have the same shape in the Anthropic Terraform provider's Claude Tag channel resource?**

Yes. On `anthropic_beta_claude_tag_slack_channel`, the resource for a Slack channel set up for Claude Tag, each of those three blocks lists an identical set of six nested attributes:

- `default`
- `slack_channel`
- `slack_default`
- `slack_grid_channel`
- `slack_parent_channel`
- `slack_workspace`

All six are read-only in every case. A path such as `sources.model.slack_workspace` therefore has direct counterparts in `sources.instructions.slack_workspace` and `sources.reply_mode.slack_workspace`, and once you know the layout under one of these settings you know the attribute names under the other two.